Between appointments, a roofing sales rep named Marcus needs to recall where the Hendricks job stands before he calls the homeowner back. He also wonders how his numbers compare with the rest of the team this month.

If his company keeps its work in the Trussi roofing CRM, the Trussi AI plugin for Claude covers both questions. Through the plugin he can ask Claude to find and open a project or a customer, and the result comes with full job detail: status, quotes, files and measurements. The same plugin lets him check the sales pipeline, the dashboard and the leaderboard. Its listed tools include `trussi_get_project`, `trussi_list_customers`, `trussi_get_pipeline`, `trussi_get_dashboard` and `trussi_get_leaderboard`. Marcus asks in plain words and does not leave the chat.